Approval from Anthropic comes before access, since only eligible organizations on Claude Platform can get the Enterprise Frontier Safeguards beta. Suppose a colleague may have sent the application last month and you want to know for certain. Sign in to the Verification Portal and read the **Enterprise Frontier Safeguards** card. A company that has applied, and now waits for Anthropic's decision, sees **View**. A company that still needs to submit an application sees **Apply**.